**Where `2026-10-21` goes in an external key request**

The value `2026-10-21` shows up in each sample curl command for fetching an external key config from the Claude API. It is sent as a string in a request header that the beta Get External Key endpoint marks as optional rather than required. The header is called `anthropic-version`, and it appears here on a call to `GET /v1/organizations/external_keys/{external_key_id}`:

```bash
curl https://api.anthropic.com/v1/organizations/external_keys/$EXTERNAL_KEY_ID \
    -H 'anthropic-version: 2026-10-21' \
    -H "Authorization: Bearer $ANTHROPIC_API_KEY"
```